**Q: Tempted to run a global find-and-replace from `output_format` to `output_config` for the SDK 1.x upgrade. Safe?**

No, a blanket replace would alter calls that are already correct. On the `anthropic` Python SDK 1.x, the edit depends on the value being passed. A raw dict has to move under the `format` key of `output_config`, and this applies everywhere, helper methods included. A model class passed to a helper stays exactly as written.

```python
# Raw dict: change it
output_format={...}               # 0.x
output_config={"format": {...}}   # 1.x

# Model class on a helper: leave it
output_format=Model               # same on 0.x and 1.x
```

Search for `output_format` and inspect each hit. When you finish, the hits that remain should be helper calls that pass a model class.